**Five dimensions of the Promptfoo Text to SQL evaluation**

The Promptfoo evaluation in the Claude Cookbook guide "Text to SQL with Claude" (September 23, 2024) uses an open source LLM evaluation toolkit to test generated SQL along five dimensions:

1. **Model type:** both a Haiku model and a Sonnet model are evaluated.
2. **Syntax:** the SQL is valid and executes without errors.
3. **Query semantics:** the SQL captures the question's intent through correct tables, joins, aggregations and groupings.
4. **Result correctness:** the SQL runs against a test database, and its output is compared with expected outcomes.
5. **Handling complex queries:** tests include multi-table joins, subqueries, window functions and complex aggregations.